Keeping Claude read-only in Microsoft 365, or restricting write actions to chosen users, depends on a particular order: accept the consent, revoke the write scopes, and only then deploy the configuration to Claude Desktop on 3P. The revocation is needed because acceptance covers all listed permissions for the whole tenant, including write scopes like `Mail.Send` and `Files.ReadWrite.All`. Without it, any user of the connector gets write actions. This tenant-wide approval is given on the admin consent screen of the Anthropic-hosted remote Microsoft 365 connector.